**Decision Guide: Does PanOS MCP Fit the Job?**

PanOS MCP is a Claude marketplace plugin for Palo Alto Networks equipment. These questions help in checking its listing against a particular need.

**Which products are being managed?** The plugin is described as controlling PA-Series firewalls and Panorama with AI. Those are the two products its listing names.

**How many firewalls are involved?** If the answer is more than one, the listing recommends the CLI (command-line) mode for multi-firewall setups and refers users to github.com/apius-tech/Palo-MCP.

**Is the subject area covered?** By the listing's count, there are 16 modules holding 117 tools. The areas it mentions include VPN, GlobalProtect, WildFire, decryption, logs, NAT, objects and security policies, and it adds "and more."

**Is the work about network layout?** Listed tools named for networking data include `get_interfaces`, `get_zones` and `get_vlans`, the two table tools `get_routing_table` and `get_arp_table`, and the pair `get_dhcp_leases` and `get_dns_proxy`.

**Do static routes need to change?** Static routes have three listed tools. Alongside `get_static_routes`, the listing shows `add_static_route` and `delete_static_route`.

**Is the aim to look or to modify?** The listing states that PanOS MCP supports read-only inspection and also staged commits.